A project's own files should never be what opens loopback to sandboxed code on a Windows machine. The choice, both the value of `network.allowLocalBinding` and whether to install with `--allow-loopback`, should come only from somewhere the machine's user or administrator controls, since it determines what sandboxed code can reach. Enforcing this falls to the embedding application, because the Anthropic Sandbox Runtime (srt) library has no way of knowing the origin of the configuration it is given.